A Java application that calls Claude in Microsoft Foundry needs two Anthropic dependencies, which Gradle or Maven can supply. In Maven they look like this:

```xml
<dependency>
    <groupId>com.anthropic</groupId>
    <artifactId>anthropic-java</artifactId>
    <version>3.27.0</version>
</dependency>
<dependency>
    <groupId>com.anthropic</groupId>
    <artifactId>anthropic-java-foundry</artifactId>
    <version>3.27.0</version>
</dependency>
```

If the application authenticates with Microsoft Entra ID, a third dependency joins them: the newest Maven Central release of the Azure Identity library, whose coordinates are `com.azure:azure-identity`.